**Is the environment key enough for a webhook handler host?**

*My always-on Claude Managed Agents worker runs fine with an environment ID and key. I assume the webhook version needs the same two values and nothing else?*

It needs a third value. A handler host for a webhook-triggered self-hosted worker (beta) keeps `ANTHROPIC_ENVIRONMENT_ID`, the environment ID, and `ANTHROPIC_ENVIRONMENT_KEY`, the environment key that the worker authenticates with. On top of those, export the webhook signing key:

```bash
export ANTHROPIC_WEBHOOK_SIGNING_KEY="whsec_..."
```

The two keys do different jobs. The environment key authenticates your worker to Anthropic, and the signing key lets the handler verify the payloads that arrive at your endpoint. Set all three variables on the machine that runs the handler before you start it.